Helping more teams use frontier capabilities for cyber defense was the purpose of four measures that Anthropic announced on August 21, 2026. Two took effect or launched with the announcement: a $35 million open-source security fund called the Defender Advantage Fund (0xDAF), and Claude Security code scans on a new model. The other two were still ahead: integration into partners' cyber defense tools, and a planned expansion of the Cyber Verification Program for vetted defenders. The model whose cybersecurity capabilities these steps were meant to spread was Claude Mythos 5.